"Is my laptop really using the company server, or did the setup miss me?" asks Amara, a data engineer who was on leave when IT rolled out new Claude Code settings.

She can answer this inside Claude Code. The company server is an LLM gateway, which forwards requests to a model provider, and the `/status` command shows whether its configuration arrived. Amara runs `/status`, opens the **Status** tab, and reads two lines:

- A base URL line, such as `Anthropic base URL`, shows the gateway address.
- The `Setting sources` line includes managed settings, if her administrators distributed the configuration that way. Managed settings are pushed to machines by MDM, registry policy, or configuration management.

If there's no base URL line, the configuration didn't reach her machine, and that is what she reports to IT.